`client.Beta.Messages.NewToolRunner` builds the beta tool runner in the Claude API's Go SDK, and it accepts converted MCP tools. With those tools gathered in a `[]anthropic.BetaTool` slice called `tools`, the call is:

```go
runner := client.Beta.Messages.NewToolRunner(tools, anthropic.BetaToolRunnerParams{BetaMessageNewParams: params, MaxIterations: 5})
```

`params` holds the message request, an `anthropic.BetaMessageNewParams`, and `MaxIterations` is set to 5 in this example.